**A three-minute wait before the bad news**

Rashid, a data analyst, sends a prompt in Claude Desktop and watches it hang for several minutes. Eventually the Code tab says **Server is temporarily limiting requests**. He assumes the service is overloaded, but he has actually reached the spending cap on his employer's in-house LLM gateway.

That gateway is answering with `429`. On this status, Claude Desktop can retry for about three minutes or longer before it shows an error, unless the response carries `x-should-retry: false`. Code then shows **Server is temporarily limiting requests**, and the Claude tab shows **Stopped by a limit**.

The gateway's maintainers have two fixes. Adding `x-should-retry: false` to the `429` response avoids the retrying. Switching to `402` also ends the wait, since Claude Desktop doesn't retry that status, and it puts their own message in a **Billing issue** card in Code.